While moving a gardening advice app from Claude Opus 4.1 to Claude Opus 5.6, a developer finds that one Python function crashes with a `TypeError`. A neighboring function that also asks for schema-shaped plant care data runs fine. Both pass something under the same argument name.

The argument is `output_format`, the deprecated parameter for structured outputs, and the Python SDK (v1.0 and later) treats it according to what it holds. A schema dictionary makes the SDK raise the `TypeError`. The repair is to move that value to `output_config.format`.

A Pydantic model handed to `parse()` or `stream()` is a different case. The SDK sends it to the API as `output_config`, so the call keeps working without edits and without a beta header. The developer rewrites the dictionary-based function and leaves the Pydantic one alone.